Samir is adding a shipping-cost calculator to a furniture store's site. It has many rules for weights and regions, and he wants proof that it works instead of clicking through checkout by hand after every change.

Claude Code supports a test-driven development workflow, in which tests are written before the code they check. It has four steps:

1. **Feed context into Claude.** Samir shows Claude the files relevant to shipping.
2. **Ask Claude to think of test cases.** Claude brainstorms what tests would validate the new calculator.
3. **Ask Claude to implement those tests.** Samir selects the most relevant ones and has Claude write them.
4. **Ask Claude to write code that passes the tests.** Claude iterates on the implementation until all tests pass.

Samir's selection in step three decides which checks the calculator has to satisfy.